**ap-processor: always ask twice**

The Payment Run reference of the ap-processor skill, part of Anthropic's Small Business plugin, describes two approvals: a coding gate for staging coded bills as unpaid bills and a payment gate for paying them. It calls collapsing the two "the single worst thing this skill could do." Claude is told to ask both questions every time, including when the owner says to just handle it. In that case Claude is to explain once why the second question still gets asked.